After a run of underwhelming chatbot demos, a procurement lead asks whether other large retailers went through the same thing before finding a fit. Lotte Homeshopping, one of Korea's top home shopping operators, did. The company was looking for a fix to slow communication between its quality assurance team and its product partners. In Anthropic's case study, Oh Ju-young of Lotte Homeshopping said: "We conducted tests and POCs with several chatbot providers and were quite disappointed. Sendbird's accuracy and flexibility, paired with Claude, solved the problems others couldn't." A POC is a proof of concept, Sendbird is a messaging platform, and Claude is Anthropic's AI model. The comparison with other providers is Oh Ju-young's own assessment.